A beekeeper logging hive inspections by chat has just been answered by the backup model and types, "What about the second hive?" The app's Claude API message thread (beta header `message-threads-2026-08-12`) can't be continued from that answer, because the API doesn't store turns written through server-side fallback.

The next request is a fresh create request. It holds the full conversation: the earlier turns, the fallback model's response, and the beekeeper's new question, along with `system`, `tools`, and this field:

```json
"thread": {"type": "create"}
```

The `server-side-fallback-2026-07-01` beta header stays on this request. When its response arrives, the app repeats its usual checks. It first looks at `stop_reason` for `"refusal"` or `"schema_enforcement_failed"`, then for a `fallback_message` entry in `usage.iterations`. If that entry is absent, the app continues the new thread from this response's `id`.